The Pipe17 connector's listing in the Claude marketplace suggests four kinds of questions for Claude. A user can ask why an order is stuck and which exceptions it has, what inventory a SKU (stock keeping unit) has at every location, how the routing rules are set up, or how a field maps between Pipe17 and a connected system. Pipe17 is an order management system for brands and third-party logistics providers.